An MCP server, where MCP stands for Model Context Protocol, gives an agent tools for working in another system, for example an issue tracker. In self-hosted Claude Managed Agents it fits two needs: reading or updating data in a service that your team uses, and using internal tools that are reachable only from your network. Your self-hosted server opens the connection from inside that network, which removes the need for an MCP tunnel. It connects to allowlisted hosts and no others.